**Q: I set `allowed_tools=["WebSearch"]` in the Python Claude Agent SDK. That means web search is the only tool my agent can touch, right?**

Not quite. The `allowed_tools` option of `ClaudeAgentOptions` lists the tools Claude may use freely, without asking for approval, which is critical for autonomous operation:

```python
options = ClaudeAgentOptions(allowed_tools=["WebSearch"])
```

Tools you leave off the list are still available, but they require approval before use. Read-only tools such as `Read` are an exception: they are always allowed by default, whether or not you list them. To take a tool away altogether, add it to `disallowed_tools`, which removes it entirely from Claude's context.